Creating a federation rule for a new workspace isn't sufficient by itself when a later Terraform configuration will manage Managed Agents resources there. With the Anthropic provider (beta), the configuration that creates the workspace and the rule has one more duty: making the rule's service account a member of the workspace, through an `anthropic_workspace_service_account` resource. The other way to get a credential uses no rule and is a login to that workspace under a fresh profile, `ant auth login --profile <new name> --workspace-id <id>`.